A catering-menu planner is deployed for clients on Google's and Microsoft's clouds as well as directly against Anthropic's API. Expecting each vendor to spell the model differently, the developer stubbed out four renaming functions and left them empty until the right spellings turned up.

All four stubs can be deleted. Claude Fable 5.2 has one model ID, `claude-fable-5-2`, on the Claude API, on Microsoft Foundry, on Claude Models on Google Cloud (Google managed), and on Claude Models on Google Cloud (Anthropic managed). Whichever party manages the Google Cloud offering, the name stays the same, so a single constant serves every current client.

A special case is needed only if a client arrives on Amazon Bedrock (bedrock-runtime), where Claude Fable 5.2 is `global.anthropic.claude-fable-5-2`.